**Output of the client-review skill**

Output is the sixth and final step of the `client-review` skill in the meeting-prep-agent plugin of Anthropic's anthropics/financial-services repository. It lists five deliverables:

- a one-page client review summary, in Word or PDF
- a performance table with benchmarks
- an allocation pie chart showing current vs. target
- recommended action items
- a meeting agenda